# Briefing: The Role of CLAUDE.md in Delivering a Vendor Agreement Review

In the commercial-legal plugin of Anthropic's claude-for-legal repository, the team's practice profile lives at `~/.claude/plugins/config/claude-for-legal/commercial-legal/CLAUDE.md`. It holds the playbook, which is the set of contract positions the team actually uses. The `vendor-agreement-review` skill draws on this file at four points when Claude delivers a review.

**As the standard of review.** The first item on the skill's pre-delivery checklist asks whether the file was loaded and quoted, as opposed to falling back on generic market positions. The second item asks whether the deal-breaker was checked first.

**As the filing instruction.** The skill's default output is the full review memo. One of its two destinations is the Drive folder named in the file's house-style section, and the other is the record in the team's contract lifecycle management (CLM) system.

**As the authority cited in markup.** If a user asks for a redline document, Claude is to use the docx skill to produce a .docx with tracked changes. The comment attached to each change cites the playbook position that the edit serves.

**As the pattern for the ending.** The `## Outputs` section of the file governs the next-steps decision tree that closes the review. Its five default branches are to draft the X, escalate, get more facts, watch and wait, or do something else. Claude is not locked into those five and should customize the options to the review just completed. In the skill's words, "The tree is the output; the lawyer picks."